**An HTTP example I'm porting sets refusal fallbacks to `"default"`. What's the C# equivalent, and does it rescue every refusal?**

The Anthropic C# SDK spells the Claude API's `"default"` form as `new Default()`, set on a `client.Beta.Messages` request along with its beta:

```csharp
Fallbacks = new Default(),
Betas = ["server-side-fallback-2026-07-01"],
```

It doesn't rescue every refusal. The outcome depends on the category of the decline. If that category has a recommended fallback model, that model re-serves the request inside the same call. In any other category the refusal stands, so keep handling `StopReason == "refusal"` in your code.

This is a beta feature, documented only for the Claude API and Claude Models on Google Cloud (Anthropic managed).